Nadia, an engineer at a subsidiary, clicks an invitation to a Claude artifact from a colleague at a sister division and sees "Page not found." Her browser is signed in to her personal Claude account.

Invitations between organizations under the same parent organization are in beta on Claude Enterprise plans. Nadia must be signed in with the address that was invited, and signed in to an organization under that same parent organization. Anyone who belongs to several organizations, or also has a personal account, needs to switch to the right one first. Otherwise the result is "This invitation isn't available" or "Page not found."

After switching, one more condition can block her: to comment, edit, or open a doc or sheet, Nadia needs Artifacts turned on in her own organization.